**Nine, six and three methods for three Zoom interfaces**

Nine methods (8 and one that is WIN32-specific) are required for `IMeetingServiceEvent`, six (5 and one WIN32-specific) for `IAuthServiceEvent`, and three for `IZoomSDKRendererDelegate`. A WIN32-specific method is one the SDK includes only when the `WIN32` preprocessor symbol is defined. The build-errors guide in the Zoom plugin of Anthropic's knowledge-work-plugins repository gives these figures as the requirements of Zoom Windows SDK v6.7.2.26830.